Three questions that a scientist may have about using AI are how to get analysis help on sensitive data while keeping the data unshared, how to request an answer whose code, assumptions and sources are visible for checking, and how to delegate an entire workflow and then test whether its output is trustworthy. These are the stated learning outcomes of AI Fluency for Scientists, a beta course from Claude Academy.